The Activity Feed is the part of the Compliance API that Claude Enterprise customers and Claude Console customers have in common. It holds an organization's activity events. Claude Enterprise organizations get further coverage: the directory of users, roles, and groups across linked organizations, the effective settings in force for each organization, the chats, files, and projects in claude.ai organizations, and sessions in apps such as Cowork, Claude Code, Claude Science, Claude in Chrome, and Claude Tag.